**AWS Marketplace plugin: guidance while browsing**

The AWS Marketplace plugin for Claude offers guidance to a user who is exploring the AWS Marketplace catalog. Its Claude marketplace listing names three kinds: contextual suggestions, relevant insights and next-best-action suggestions. According to the listing, all of this guidance is delivered within Claude as the user explores the catalog.